Organization settings > Projects is where the new Claude Projects beta is turned on. An Owner can enable it there, according to Anthropic's changelog entry of November 30, 2026. The beta applies to Team and Enterprise plans, and Projects is the feature in which Claude splits related work into threads and runs them in parallel.